A developer working in Claude Code, whether on desktop or from the terminal, has two ways to start design work there: ask Claude to turn an idea into a design, or run a command that creates, edits, and syncs design projects.

```
/design
```

Bringing a design system over from Claude Code takes a separate command.

```
/design-sync
```

Both commands serve Anthropic's Claude Design, letting work move between it and Claude Code.